**Our team uses Zoho PageSense for more than experiments. Am I right that its MCP connector for Claude can also get at heatmap and funnel insights?**

That's right. The Zoho PageSense MCP connector, the integration on the Claude marketplace that links AI assistants to Zoho PageSense, can access insights from five areas: experiments, heatmaps, funnels, polls, and visitor analytics. Heatmaps and funnels are both on that list, alongside the experiment insights you already expected, and poll and visitor analytics insights are covered as well. The connector's listing presents this access as part of its broader purpose, which is letting AI assistants analyze and optimize website visitor behavior using natural language.